# The authorization server's two roles in Claude connector sign-up

In sign-up from a connector, part of the signing in with Claude beta, a developer's authorization server both answers a request and makes one. Seeing the two roles separately explains several prerequisites.

**As the party being asked.** Claude sends its request to the authorization server and asks for access to the person's account with the developer. Granting that access is the person's decision, so the developer needs a permission screen: a page of their own where someone allows an OAuth client, such as Claude, into their account.

**As the party asking.** Inside Claude's request sits a second one, the developer's sign-in request. It travels to `auth.claude.com` and asks who the person is. The person approves it on Claude's approval page, which is a different page from the permission screen.

In the second role the server acts for the developer's OAuth app in the Claude Console. If that app is a confidential client, the server must be able to authenticate as the app, for instance with a client secret or with client assertions from AWS, Google Cloud or Kubernetes. The app's client authentication also has to be set up to accept this server.

**When a vendor hosts the login.** Hosting by a vendor is acceptable, but the developer must keep control of the authorization endpoint and the login page. A separate requirement concerns the homepage, which must be on a domain that the developer can prove they control.